One tunnel token and one set of certificates serve every host in a multi-VM MCP tunnel deployment on Claude Platform (research preview) that uses Docker Compose. A second or third machine therefore reuses what the first already has. On each added host you set `TUNNEL_TOKEN` and start the stack with `docker compose up -d`, having first copied over the deployment directory, `mcp-tunnel/`.